**Questions and answers about the OnePay integration's tools for Claude**

*How many tools does the OnePay integration list, and how are they named?*

Its Claude marketplace listing shows 20 tools, the named functions that Claude can draw on once OnePay is connected. Each name opens with the prefix `get_`, without exception. In the listing's alphabetical order, `get_account_features` comes first and `get_user_accounts` comes last.

*What does the listing suggest doing with OnePay and Claude?*

It offers three examples. A user might review last month's budget, analyze a category of spending, or save up for their next milestone.

*Which tools have names related to saving?*

There are two, `get_savings_goals` and `get_pay_autosave_enrollment`. By name, they are the closest match for the listing's example of saving toward a milestone.

*Is there anything for credit scores?*

Yes. The integration includes `get_credit_score`, `get_credit_score_factors` and `get_credit_score_history`, which makes three of the 20 tools.

*What are the tools with "atwork" in their names?*

Two tools share the `get_atwork_` prefix: `get_atwork_earnings` and `get_atwork_instapay_availability`. The listing names them without explaining them further.

*Does a tool cover rewards conversion?*

The list includes `get_rewards_conversion_rates`.

*How much of the list do these answers account for?*

The three credit score tools, the two saving-related tools, the two `get_atwork_` tools and `get_rewards_conversion_rates` make eight. Adding `get_account_features` and `get_user_accounts` brings the count to ten, half of the OnePay integration's 20 tools.